# Troubleshooting: things that vanished after updating Claude Code in April 2026

**Symptom: `/vim` is not available.**
Claude Code 2.1.92 (April 4, 2026) removed the command. Vim mode itself remained, and its toggle is reached through `/config` → Editor mode.

**Symptom: `/tag` is not available.**
That command was removed in 2.1.92 as well.

**Symptom: `/release-notes` shows a list to choose from.**
This was intended. The 2.1.92 release turned `/release-notes` into an interactive version picker.

**Symptom: thinking summaries no longer appear in an interactive session.**
Version 2.1.89 (April 1, 2026) stopped generating them by default in interactive sessions. One entry in settings.json brings them back:

```json
{
  "showThinkingSummaries": true
}
```

**Symptom: a session started by a script is absent from the `--resume` picker.**
In 2.1.90 (April 1, 2026) the picker was changed to leave out sessions that were created by `claude -p` or by an SDK invocation.

**Symptom: settings.json produces a validation error about `cleanupPeriodDays`.**
Check whether the file contains this entry:

```json
{
  "cleanupPeriodDays": 0
}
```

Claude Code 2.1.89 began rejecting a value of `0` with a validation error. In earlier versions the zero was accepted and silently disabled transcript persistence, so transcripts could go unsaved without any notice. The fix is to take the zero out of the file.

When a symptom does not match expectations, `claude --version` prints the installed version for comparison with the release numbers listed here.